**Q: Claude asked my browser to open `example.com` with no protocol. Reject it? And what about `file:` links?**

Accept the first and refuse the second. For the `navigate` member of the browser use tool (`browser_toolset_20260801`), read a `url` that lacks a scheme as `https://`. Only `http` and `https` are allowed; answer `file:`, `javascript:`, `data:`, and any other scheme with an error result. Use a URL parser for that check rather than a string prefix, because the API doesn't filter the URLs Claude opens.

`url` can also be a history keyword: `"back"`, `"forward"`, or `"reload"`. On success, send a short acknowledgment, and include a `browser_state` block (which reports tab details such as titles and URLs) when the tab's URL or title changed.